Dmitri tutors music theory online and draws his lessons on Zoom whiteboards. He is tired of adjusting how each board is shared by hand and wants a small program to change that setting for him. Which permission should the program ask for?

The call he needs is the Update whiteboard share setting API. In the classic OAuth scopes reference of the partner-built Zoom plugin for Claude, where each scope is a named permission followed by its associated APIs, that call appears under two scopes. `whiteboard_share_setting:write` is described as "View and manage your whiteboard sharing settings", and `whiteboard_share_setting:write:admin` as "View and manage account's whiteboard sharing settings". Neither lists any other API.

Since Dmitri is changing only his own boards, `whiteboard_share_setting:write` fits. A tool managing sharing for an entire music school's account would use the admin form.